Pydantic's `BaseModel` is the base class for describing a feedback classification when using structured outputs, the Claude Platform feature that makes Claude's response follow a JSON schema, from the Python SDK. A subclass lists one typed field for each piece of information that Claude returns:

```python
from pydantic import BaseModel


class Classification(BaseModel):
    category: str
    confidence: float
    tags: list[str]
    sentiment: str
```

Here `category` and `sentiment` are strings, `confidence` is the confidence score as a float, and `tags` is a list of strings. The class is passed as `output_format` in a request to a supported model such as `claude-opus-5-6`.